**A second read on client-facing language**

Before a firm reviews language meant for clients, a draft can get a second read against the SEC Marketing Rule. That read marks passages that may need a closer look from the chief compliance officer (CCO) and proposes new wording and disclosures. Its outputs are a clean redraft plus a working file for the CCO. Nothing is approved by this step, because the firm's own review still follows. Anthropic offers the check as the compliance workflow of the Claude for Financial Advisors plugin.